"No drive-by refactors, renames or cleanups" is a scope rule, a prompt line meant to limit what a coding agent touches. It does not cancel the ownership sentence, "You are the owner and long-term maintainer of this codebase, and its design is up to you." Anthropic tested Claude Fable 5.2 with the scope rule placed earlier in the same prompt, and the model consolidated duplicated code in more than half of the runs anyway. Where the user owns the code and wants minimal change, leave the ownership sentence out.